**Q: My remote MCP server sometimes needs over a minute before it sends the first bit of a reply. How do I make Claude Code wait?**

Claude Code gives an HTTP, SSE, or claude.ai connector server 60 seconds by default to start responding to each request. To allow longer, set a value above `60000` milliseconds in one of two places. The first is the `MCP_TIMEOUT` environment variable:

```bash
MCP_TIMEOUT=120000 claude
```

The second is the `timeout` field in the server's configuration entry. Keep in mind that the `timeout` field also caps the whole tool call for that server, so choose a number that covers the complete call.